Two features share a Claude workspace at a crossword-puzzle company: clue writing runs on Claude Opus 5.5 and hint chat runs on Claude Opus 5.6. A developer plans to tighten the cap on clue writing alone by editing the entry labeled "Claude Opus 5.5."

That edit would reach both features. The Rate Limits API updates workspace limits per rate limit group, and a group can cover models that its `display_name` doesn't mention. Here the group's entry contains:

```json
"models": ["claude-opus-5-5", "claude-opus-5-6"]
```

A request to `POST /v1/organizations/workspaces/{workspace_id}/rate_limits/{rate_limit_id}` for the Claude Opus 5.5 group therefore also covers Claude Opus 5.6. Before updating, the developer should read the entry's `models` list from the organization or workspace list endpoint to see which models share the limits. The update needs Admin API credentials and is not available on Claude Platform on AWS.